# Design note: two ways Claude Code refuses a file change

Claude Code has two controls that can stop Claude from changing a file. One matches particular paths, and the other draws a boundary around the session.

## `Read` deny rules

A path matched by a `Read` deny rule can't be changed with the Edit or Write tool, and a new file can't be created there. Both tools alter content that Claude must be able to read back, so the call is refused before any file access. Edit fails with "File is covered by a Read deny rule in your permission settings and cannot be edited", and for Write the ending is "and cannot be written". NotebookEdit falls outside these rules, so a file that must stay untouched also needs an `Edit` deny rule on the same path. To allow changes, remove or narrow the `Read` rule in `/permissions` or in settings.

## `permissions.blockWritesOutsideWorkingDirectories`

With this setting on, writes to paths outside the session's working directories are refused, whichever permission mode is active. The message can begin "<path> is outside <dirs>; the permissions.blockWritesOutsideWorkingDirectories setting blocks writes outside the working directories". A refusal needs no action when Claude shouldn't write to that place.

The boundary can be widened to an existing directory that contains the path, with `/add-dir <directory>` at the prompt or `--add-dir <directory>` at startup. For a directory that should be writable in every session, use `permissions.additionalDirectories` in user or managed settings. Claude Code's settings files, such as `~/.claude/settings.json`, are the exception: after their directory is added, the write is refused because the target is a settings file, and you have to edit it yourself.